**Invoice tools in the Brightflag plugin for Claude**

The Brightflag plugin for Claude provides four invoice tools among the 18 tools on its Claude marketplace listing. Brightflag is an Enterprise Legal Management platform, and the plugin lets users interact with its matter, vendor and spend data within Claude. The invoice tools are:

```
get_invoice
get_invoice_review
get_invoice_workflow
search_invoices
```

Three of the names begin with `get_`, and one begins with `search_`.